**A contractor built our agent under their own Anthropic account and is handing over its Claude Fable 5.2 conversations. Will the thinking blocks work in ours?**

Only if your account is linked to the contractor's. At the November 9, 2026 launch, thinking blocks (the reasoning content in a response) from Claude Fable 5.2 and Claude Mythos 5.2 worked only in the account that produced them or in an account linked to it. An unrelated account fell outside that rule, even when it called the same model.

A separate limit concerned models rather than accounts. No other model read thinking blocks from these two models, and the API dropped the blocks without an error on a switch to another model.